**`.next_page_info()` and its sibling methods (Anthropic Python SDK)**

`.next_page_info()` returns the details with which the next page of a Claude API list result will be fetched. It sits beside `.has_next_page()` and `.get_next_page()` on a page returned by a list method in the Anthropic Python SDK. The three give more granular control than the automatic loop over all pages.

```python
first_page = await client.messages.batches.list(limit=20)

if first_page.has_next_page():
    print(first_page.next_page_info())
    next_page = await first_page.get_next_page()
```

Remove each `await` for non-async usage.